**A new option for web tasks when leaving Claude Opus 4.7 or older**

Upgrading from Claude Opus 4.7, Claude Opus 4.6, Claude Opus 4.5 or Claude Opus 4.1 to Claude Opus 5.6 brings an added capability along with the settings to review. If part of your agent's job happens within webpages, the new model supports a tool intended for that kind of task. Its name is the browser use tool.